**"Cannot evaluate: classifier outside advisory"**

*We added a Claude Approvals policy file to a subdirectory of our repo, and now the check title is "Cannot evaluate: classifier outside advisory". I thought a custom classifier could go anywhere in the policy. What changed?*

Placement can be restricted. With a policy file in a subdirectory, some custom classifiers belong only under `advisory` in the policy. The title means that Claude Approvals, the GitHub pull request check that reports who still has to approve, found such a classifier outside `advisory`. Move the classifier under `advisory` to fix it. The restriction covers some custom classifiers, not all of them, and the condition for it is the subdirectory policy file.